# How to read a remote session transcript with the Compliance API

The Compliance API returns the transcript of one remote session from `GET /v1/compliance/apps/sessions/remote/{claude_remote_session_id}/messages`. The path parameter is the session identifier, which has the form `cse_...`. A transcript covers user prompts, assistant responses, and tool calls with their results. It leaves out thinking blocks and images.

**1. Request the first page.**

```http
GET /v1/compliance/apps/sessions/remote/{claude_remote_session_id}/messages?limit=1000
anthropic-version: <version>
x-api-key: <key>
```

`limit` accepts values from 1 to 1000 and defaults to 100. Messages arrive oldest first because `order` defaults to `asc`. Add `order=desc` to start from the newest.

**2. Follow the pagination token.** Send the `next_page` value from the response back as `page`:

```http
GET /v1/compliance/apps/sessions/remote/{claude_remote_session_id}/messages?limit=1000&page=<next_page value>
```

Treat the token as an opaque string, since its format may change without notice. You have the whole transcript only once `next_page` is null.

**3. Keep the order you were given.** Each entry in `data` has an `id` such as `csev_abc123`, and the entries are already arranged by transcript position. Their `created_at` values are commit timestamps, which may tie or invert under concurrent writes. Sorting by `created_at` can therefore scramble the conversation.

**4. Read the metadata.** Next to the paginated `data` array, the response carries a `session` object that describes the session. Two of its fields, `session.user.email_address` and `session.started_by_user`, are always null on this endpoint. Take those values from the remote sessions list endpoint.